Ingrid supports a finance team whose instructions for Claude include an Excel template. The spreadsheet is not plain text, so she cannot paste it into her Terraform configuration, and she asks what Terraform will record about it.

For this case, the `anthropic_beta_skill` resource of the Anthropic Terraform provider, which manages a Claude skill (a directory of files with a `SKILL.md` at its root), offers `source` inside a `file` block. It gives the path of a file on disk to upload and is meant for binary or large files. Terraform state stores only the file's SHA-256 hash.

```terraform
file {
  path   = "my-skill/template.xlsx"
  source = "${path.module}/files/template.xlsx"
}
```

Ingrid can read the hash from the read-only `source_sha256` map. It holds the SHA-256 of each file whose content comes from `source`, as lowercase hex, keyed by the file's `path`, here `"my-skill/template.xlsx"`.